**claude.ai connectors in Claude Code cloud sessions**

A Claude Code cloud session doesn't fetch claude.ai connectors (MCP servers from claude.ai) by itself. The cloud host passes them into the session. Three things govern them there: the claude.ai organization settings, whichever MCP allowlist and denylist settings reach the session, and any `managed-mcp.json` file on the host that runs it. Be aware that an allowlist or denylist entry for a connector's URL may fail to match, since the host can supply the connector under another URL.